`/claude-api latency-optimize`, the workflow for cutting the time a Claude API task takes, fixes where its request to approve billed measurement goes. First it makes a multiple-choice `AskUserQuestion` call about the developer's restrictions, such as the cost limit and the latency metric. Once the answers are in, it prices the spend on them and asks for approval, and that request ends the turn. The order matters because an approval request printed ahead of the `AskUserQuestion` call never gets a reply.